Returning a tool's output by hand means appending a user message that points back at the `tool_use` block's ID, as in this Python fragment:

```python
messages.append({"role": "user", "content": [
    {"type": "tool_result", "tool_use_id": block.id, "content": result}
]})
```

The step sits inside `while True`, after `client.messages.create(model="claude-opus-5-6", max_tokens=1024, messages=messages, tools=tools)` has returned and `response.content` has been appended with the assistant role. It repeats until `response.stop_reason` is `end_turn`. This whole cycle is the hand-written Messages API agent loop, most of which Claude Managed Agents (beta) replaces.